**`ANTHROPIC_DEFAULT_OPUS_MODEL`, `ANTHROPIC_DEFAULT_SONNET_MODEL` and the self-hosted runner**

These two environment variables choose the default Opus and Sonnet models, and both should be set on a Claude Code self-hosted runner. Version 2.1.354 (December 21, 2026) changed the runner's default Opus and Sonnet, and without access or quota, sessions can fail, hang or switch model. The variables have a gap: they don't cover a session that is sent `claude-opus-5-6` by name. If your gateway lacks that model, either add it or put this in the runner's settings:

```json
{
  "fallbackModel": ["claude-opus-5-5"]
}
```